**Reporting what caching added to a faster setup**

A final Claude API configuration keeps prompt caching and two other changes, and a reviewer asks how much caching mattered. The answer's form follows how the testing was done. If every change had been timed by itself, caching's own ratio from that test is given, with a label saying it was measured alone. If the configuration came out of a search, the report shows how far the result shifts with caching alone removed. Either figure is that change's contribution, listed under the result for each kept change.